`page` is the optional query parameter that paginates `GET /v1/organizations/analytics/usage_report`, the legacy Claude Enterprise endpoint for token usage over time. Its value is a string cursor taken from the `next_page` field of a previous response. The cursor is opaque, so a client passes back what it received. In the example, `<next_page>` stands for that returned value.

```http
GET /v1/organizations/analytics/usage_report?starting_at=2026-03-01T00:00:00Z&page=<next_page>
```